Which user triggered this call to Claude, or which feature did it come from? A developer can answer by looking at the request inside the application's own traces, where it can be linked to the user or feature that sent it. The capability is part of OpenTelemetry tracing, offered by the Anthropic SDK and the Claude API, and the result is visible in the observability platform already in use.